**Q: `Your claude.ai account already has a connector`. Is that an error I have to clear first?**

No, Claude Code's `claude mcp add --web` continues after printing it. A connector is a remote MCP server added to your claude.ai account, and the command still needs you to finish on claude.ai. If claude.ai tells you the address is already added, connect that existing connector rather than trying to add another.

Use the same account and organization on claude.ai that Claude Code is signed in to. Once the connector is connected, run `/reload-plugins` in an open session or start a new one, then run `/mcp` to check that it's listed.